**Q: Surely data retention rules are checked against the top-level `model` only? With Claude's advisor tool, the advisor is just a setting inside a tool definition.**

No, the advisor model counts too. Covered Models, of which Claude Opus 5.6 is one, require 30-day data retention unless your organization qualifies to use them with zero data retention. That requirement follows the model into the advisor role, where it gives mid-generation guidance to the executor (the model named at the top level of the request).

So if you put `claude-opus-5-6` in the `model` field of the beta advisor tool, your organization or workspace has to meet the requirement. When it doesn't, the request fails.